**Q: How do I tag Claude Code usage by department and cost center?**

Set the `OTEL_RESOURCE_ATTRIBUTES` environment variable, giving it your own key-value pairs. An example value:

```
department=engineering,cost_center=eng-123
```

Claude Code attaches these tags to every OpenTelemetry metric and event it emits, so you can filter and aggregate by them, for instance totaling usage for cost center `eng-123`. The metrics arrive in Google Cloud Monitoring with the custom attributes attached. The same holds if you send them to another monitoring solution such as Grafana or Splunk.